Before a rollout meeting, a chief of staff at a small design studio wants a complete list of the kinds of software that an HR assistant can be hooked up to, so that she can match each kind to something the studio uses.

The HR plugin in Anthropic's knowledge-work-plugins repository defines seven connector categories. Each has a placeholder, which plugin files use to stand for whatever tool the user connects in that category:

- ATS (applicant tracking system): `~~ATS`
- Calendar: `~~calendar`
- Chat: `~~chat`
- Email: `~~email`
- HRIS (human resources information system): `~~HRIS`
- Knowledge base: `~~knowledge base`
- Compensation data: `~~compensation data`

The list is made of categories because the plugin describes its workflows without tying them to specific products. She can write the studio's own tool beside each line, and any MCP (Model Context Protocol) server in that category works.